The decision states of the Enterprise Frontier Safeguards (EFS, beta) application number four, and each appears on the application's page in Anthropic's Verification Portal. **Approved** with **Finish setup** sends you on to setup. **You're approved** with **Set up organizations** means the EFS terms aren't open to your company, so click **Contact support** for EFS. **Setup isn't open for this organization yet** means you're approved but this organization can't accept the terms, and the next click is again **Contact support**. **Not eligible yet** means Anthropic didn't approve the application or the approval ended.